# Worked example: two screenshots from a Claude for Microsoft 365 rollout on Bedrock

An Owner turns on add-in sign-in in the Enterprise Admin Console for an organization that uses Bedrock. Two members report that the Claude add-in won't finish signing in, so she asks each for a screenshot.

**Screenshot one: "Claude isn't available for your organization here".** This member can't use add-in sign-in in the organization he chose. The Owner confirms that the Connection page under Desktop 3P is saved, that "Allow sign-in from the Claude add-in" is on under Office Agents, and that he's still a member. All three hold. It turns out that he picked another of the company's organizations, so she asks him to select "Sign out" and sign in again.

**Screenshot two: "This add-in can't use your organization's Bedrock base URL".** The console connection has a custom Bedrock base URL, which the add-in doesn't support. Had the connection used Bedrock Mantle, also unsupported, the text would have been "This add-in can't use your organization's inference provider".

She has two ways forward:

1. Edit the connection on the Connection page. The same edit applies to Claude Desktop. After the fix, she would ask members to select "Try again" or sign in again.
2. Leave the connection alone, turn off "Allow sign-in from the Claude add-in", deploy the add-in with its own connection, and ask members to select "Sign out".

She wants Claude Desktop to keep its custom URL, so she takes the second route. Because members see "Claude isn't available for your organization here" once sign-in is off, her announcement tells them to expect that message.